Staying on subject and pointing to further reading are scored with separate targets in the car insurance example of a Claude support chatbot. Of all responses, 95 percent should be directly related to car insurance or to what the customer specifically asked, which is the goal for topic adherence. Among interactions where extra information could benefit the customer, 80 percent should include relevant links or sources, and the metric that tracks this is citation provision relevance.